Where a large file is stored decides whether Claude Desktop, connected to Claude for Government, will attach it. Once a file exceeds 400 MB, it can't be attached from OneDrive or from any drive besides the computer's main drive. A copy placed in a main-drive folder outside OneDrive's sync, Downloads for example, can be attached instead. Attempts from the limited locations end in **Couldn't attach**, accompanied by the text "files from this location are limited to 400MB".